**Numbers required for marketed and late-stage rivals**

A bare mention of "common AEs" (adverse events) is not enough for a marketed or late-stage competitor; incidence rates are required. Each pivotal trial likewise needs response rates, confidence intervals and p-values, tied to its population, line of therapy and comparator. The profile is rounded out by dose, frequency and route of administration, limitations and unmet needs, head-to-head data when it exists, and, for marketed products, commercial context drawn from public filings. These are the Level 1–2 requirements in the Research phase of Anthropic's asset-comps skill, found in the anthropics/life-sciences repository.